A developer named Ifeoma supports two plants that model parts in different CAD packages. She is reading through a manufacturing plugin to judge how much would have to change if a second package were supported one day.

In Claude for Manufacturing, the skill that generates CAD variants is design-space-explore. It has one CAD implementation, Autodesk Fusion, placed behind one interface. The file `reference/cad-adapter.md` describes that interface and also covers the connector behaviors that break a naive script, so it is where Ifeoma should start. The skill records the backend as `cad_backend` on the manifest, the per-variant record it hands to the `trade-study-report` skill. The stated purpose of that field is to let a second CAD connector drop in later without a contract change. For now no other backend exists, so only the Fusion plant can use the skill.